# The Admin API for Claude Console organizations

Bringing a team onto the Claude API involves a fixed set of chores in the Claude Console: inviting people, creating a workspace, adding members, checking which API keys exist, and setting up an identity for CI. Done by hand, these steps leave no record and stop being practical after a few teams.

The Admin API turns those controls into REST endpoints under `/v1/organizations`. It can invite users, set their roles, create workspaces and add members, audit API keys, provision service accounts, and read rate limits. The calls you try interactively also run unchanged in a provisioning script or a scheduled audit job.

## Using it from Python

The Anthropic Python SDK wraps the endpoints as `client.beta.organization`. Version 1.1.0 is the first release that has this namespace, so the requirement is `anthropic>=1.1.0`. The Claude Cookbook's Admin API notebook, published August 26, 2026, additionally asks for Python 3.11+.

## Who can use it

The Admin API isn't available for individual accounts. To follow the notebook, you need a Claude Console organization in which your role is `admin`, `owner`, or `primary_owner`.

Three kinds of credential are accepted:

1. An OAuth token that carries the `org:admin` scope.
2. An Admin API key.
3. A personal or service account key that isn't scoped to one workspace.

Only organization admins can create the first two. An API key scoped to a single workspace can't call the Admin API, so an application key with that scope is the wrong credential for organization management.